**Does Claude's checking stop at the numbers in the text? What about figures?**

Figures can be checked too. After Claude has verified a paper's statistics in Claude.ai using the manuscript and raw data you uploaded, ask a follow-up about the visuals. Claude compares graphs, charts and tables with the raw data values to catch misrepresentations or errors. Be specific about which figure and which elements you care about, for example:

```
Check that all bar heights, error bars, and data points in Figure 2
match the actual data values. Show me any discrepancies.
```

This tells you whether the visual representations in the paper match the data underneath them.